**Claude Fable 5.2: conversion list for captured request bodies**

Claude Fable 5.2 rejects several request shapes before its preserved-thinking check, which matches replayed `thinking` blocks to their conversation, ever runs. Captures from an older model need these converted before breaks can be measured:

- `thinking.type` of `enabled` or `disabled`
- `tool_choice` forced to `any` or `tool`
- an assistant prefill as the last message
- non-default `temperature`, `top_p` or `top_k`

The probe script that replays captures leaves a prefill unconverted, and the resulting 400 appears in its "not evaluated" line.